An allow list for a single command that registers successfully yet never takes effect in Anthropic Sandbox Runtime (srt) can come from a non-ASCII id. The proxy username has room for 255 bytes, and when the encoded form of such an id does not fit, the list goes unused. Keeping ids ASCII is the advice that follows. A second limit is 100 characters: anything past that point plays no part, as with every attribution key. Both limits apply to the `commandId` given to `registerCommandNetworkLists`.